A pod or host can be refused when the installs of an MCP tunnel in Claude Enterprise total more than three of them. Pods and hosts both count as tunnel clients. So before a second Helm install joins the tunnel for a certificate option change, add up the clients that already run and fit the new install into what is left. The Helm value to choose for this is the second install's `gateway.replicaCount`.